Marta runs IT at a logistics firm and wants every Claude sign-up on the company email address pulled under central control on day one. Her identity team hasn't finished the login setup yet, and she wonders whether she can flip that switch first anyway.

The feature she wants is domain claiming in Claude Enterprise, which routes everyone signing in with the domain's address into the organization. It belongs at the end of the four must-do prerequisites that precede group setup. The other three are two directly assigned Owners as lockout insurance, an identity provider connection with single sign-on enforced, and the provisioning app in the identity provider. Claiming waits for that groundwork because people whose accounts move need a working way to sign in afterward. Marta lets the identity team finish its part and schedules the claim last.